**Delegating CMEK configuration to Claude Code**

A developer who already works in Claude Code can ask it to configure a Google Cloud KMS key as Claude's customer-managed encryption key (CMEK), in place of working through each setup step unaided. The request is ordinary English that states the goal and the key provider, placed after the `/claude-api` command:

```text
/claude-api help me configure a customer-managed encryption key with Google Cloud KMS
```